`slack_channel_set_up_settings_conflict` is an error code that the Claude API's beta Delete Bundle Credential endpoint can return when asked to delete a credential from a Claude Tag Bundle. Its HTTP status is 409. Like the endpoint's other specific codes, it is found in the response body as the value of `error.details.error_code`.